Users of a recipe and grocery-ordering assistant type one-line messages, yet its input token counts run far beyond the length of those messages. The assistant can call a dozen store functions, and its product search returns long lists.

Tool use on the Claude API adds tokens in three places. First is the `tools` parameter, which carries every tool's name, description and schema. Second are `tool_use` content blocks, which hold the tool calls and count in both API responses and requests. Third are `tool_result` content blocks, sent in requests with each tool's output.

For this assistant, that means auditing the twelve definitions for wordy descriptions and oversized schemas, and returning fewer products per search. Separately from these three sources, the API includes a tool use system prompt whenever `tools` is used, and its model-specific token count is also billed.